A plugin author is evaluating his Claude Code plugin and wants some runs to happen without certain built-in tools, so he can see how the plugin performs when, say, the Agent tool is unavailable.

Claude Code 2.1.299 added two ways to do this in `claude plugin eval`, the command that runs plugin evals. The `--disallow-tools` flag goes on the command line, and the `disallowed_tools` field goes in an eval case. Both keep specific built-in tools, such as Agent, out of eval runs.

Spelling differs between the two, which is easy to trip over: the flag is `--disallow-tools` with hyphens, while the case field is `disallowed_tools` with an underscore. He can reach for the flag when invoking a run, or record the restriction in a case's definition with the field.